**Q: GitLab.com for one team, a smaller hosted CI vendor for another. Same federation risks on both?**

The same risk, but not the same safety net. Both may be shared issuers, meaning that one token issuer serves many customers. On such an issuer, a Workload Identity Federation rule that doesn't name your own organization, project, or repository would accept tokens from every customer of that issuer.

The Claude API rejects that kind of rule on certain shared issuers, such as GitHub Actions and GitLab.com. Don't rely on that check for other issuers, including your smaller vendor. Write every rule so that it names your own organization, project, or repository on that platform. If a team uses GitHub Actions, identify the repository with the `repository_id` claim.